Two weeks into administering claude.ai for a research institute, a new administrator wants a map of the collections where add-ons are kept. She has heard that the institute runs some and that scientists keep their own.

These collections are plugin marketplaces, the places Plugins live in. The Claude API lists them with List Plugin Marketplaces:

```
GET /v1/organizations/plugin_marketplaces
```

The result is ordered newest first and includes both kinds: the organization's own marketplaces and its members' personal ones. To look at a single marketplace, she calls Get Plugin Marketplace, which retrieves one by ID:

```
GET /v1/organizations/plugin_marketplaces/{marketplace_id}
```

The first call gives her the overall picture across the institute and its scientists, and the second lets her return to any one marketplace she needs to examine.